**Q: We're drafting a team rule for reasoning settings on the Claude Messages API. When is a hand-set token budget the right call?**

Write the rule around adaptive thinking and list two exceptions. A hand-set budget is extended thinking (`thinking.type: "enabled"` with `budget_tokens`), a deprecated feature that belongs in only these cases:

1. The model rejects adaptive thinking and you need it to think.
2. Existing code already sets a budget, and you're maintaining it until you can migrate.

Every other request should use adaptive thinking. That includes a model that accepts both modes, so accepting a budget is no reason to send one. When someone wants control over how deeply such a model reasons and what it costs, they should adjust effort.